A landscaping contractor keeps his client list in a niche tool that is not among the plugin's listed ones, and he does not want to be told to switch to something better known. The connector neutrality rule (`shared/connector-neutrality.md`) in Anthropic's small-business plugin for Claude fixes how the options are presented: "We have it, or we connect it, or we fall back." They come in that order, said once, with the trade-off in one line. Elsewhere the same rule explains that a connector missing from its category table is reached through `build-connector`, which checks the connector directory first and connects through Zapier otherwise; once connected, it joins its category as a peer. The rule also forbids pitching a competing tool because the plugin's own is missing. His existing tools, not a vendor preference, decide what gets called.